**Twenty languages for voice input**

Twenty languages in total were supported for speech-to-text once ten more had been added to Anthropic's agentic coding tool. Speakers of Danish, Swedish, Norwegian, Dutch, Czech, Polish, Russian, Ukrainian, Greek and Turkish gained voice transcription in that step. The expansion was the Voice STT update that shipped in Claude Code 2.1.69.